# FAQ: launch day for company sign-in on a Claude Code gateway

These answers are for teams turning on `inferenceIdpOidc`, the managed setting that lets developers sign in to an LLM gateway with their company accounts.

**What do terminal users do?**
They start `claude`. If the sign-in screen doesn't appear by itself, `/login` opens it. Pressing Enter brings up a page in the browser, where they sign in.

**And VS Code users?**
Sending a message opens the sign-in screen. They click **Cloud gateway** and then **Sign in**.

**How do we confirm that it worked?**
Ask a developer who has signed in to run `/status`. Their account should be named on the `Gateway sign-in` line.

**We already manage Claude Code with a device-wide MDM policy. Can the sign-in settings go in a managed settings file?**
No. When such a policy exists, Claude Code reads `inferenceIdpOidc` only from it, so the settings must be added there. They are deployed in a single place, either one managed settings file or one device-wide MDM policy.

**We use a policy helper. Does that matter?**
Yes. Put the sign-in settings in the MDM policy or managed settings file that names the helper.

**Some laptops run an older Claude Code. Can we remove their keys now?**
Not yet. Versions before v2.1.347 ignore `inferenceIdpOidc`, so those laptops keep the credential they have, an `apiKeyHelper` for example, until they update.

**Should build machines get the same settings?**
Leave `inferenceIdpOidc` off CI runners, self-hosted runners, and any machine where nobody can sign in. Give CI runners a credential instead.